**Claude kicked off some stuff in the background. Where do I see it in the desktop app?**

Open the tasks pane. In Claude Code Desktop, the Code tab of the Claude desktop app, the tasks pane lets you watch the subagents and background commands that a session has running. A session is one conversation with Claude about your code.

A few features have similar names, so keep them apart. Scheduled tasks run Claude automatically on a recurring basis, such as a weekly dependency audit. Parallel sessions, opened from the sidebar, let you work on multiple tasks at once. The tasks pane is the one for observing what a session currently has in progress.